**Our organization is on legacy zero data retention. Can we try Claude Mythos 5.2 instead, if Claude Fable 5.2 is off limits?**

*I'm guessing the restricted model has looser retention terms.*

It doesn't. Claude Mythos 5.2 and Claude Fable 5.2 carry the same requirement: both are Covered Models, and both require 30-day data retention. Under legacy zero data retention, known as Legacy ZDR, neither model is available, so swapping one for the other changes nothing. The single exception is express authorization from Anthropic. Until your organization has that authorization, leave both `claude-fable-5-2` and `claude-mythos-5-2` out of plans that depend on staying under Legacy ZDR.